**Q: The responses I want Claude to generate sometimes have no errors to report. Can my schema let that field be null?**

It can. A Pydantic model used with Claude structured outputs (the Claude API feature that makes a response follow your JSON schema) may declare an optional, nullable field. Write the type as a union with `None` and give it a default of `None`. In an API response schema, the line is `errors: list[APIError] | None = None`, which allows either a list of `APIError` objects or `None`. Pass the model as `output_format` to `client.messages.parse()` in the Anthropic Python SDK. A trimmed schema showing the pattern looks like this:

```python
from pydantic import BaseModel


class APIError(BaseModel):
    code: str
    detail: str


class APIResponse(BaseModel):
    status: str
    errors: list[APIError] | None = None
```